**Troubleshooting: Claude Tag can't check a Slack channel for guests (`users:read`)**

**Symptom when Claude replies.** Someone mentions `@Claude` in a Slack channel and gets this fixed message:

> Claude can't check this channel for guests because it's missing the required Slack permission (users:read). A workspace admin needs to reinstall Claude to grant it.

**Symptom when Claude posts.** If the same failure hits while Claude is posting a message rather than replying, no fixed text appears. Claude explains the problem in its own words, and the error it relays underneath reads:

> message not delivered: Claude can't check this channel for guests because the Slack app is missing a permission (users:read); a workspace admin must reinstall Claude to grant it.

**Cause.** Two conditions combine. First, the Claude Tag setting **How should Claude work in channels with guests** is **Restrict** or **Channel only** for the channel's scope, so Claude looks for guests in the channel before it replies. Second, the workspace's install of the Claude Slack app is older than the `users:read` permission, which that guest check depends on.

This is one case of a wider pattern: most Slack app permission errors in Claude Tag come from a permission that wasn't part of the app when the workspace approved it.

**Fix.** A Slack workspace admin re-approves the app from Claude for Slack (claude.com/claude-for-slack). No uninstall should come first, because the re-approval installs over the existing app. It grants the current permission set, keeps existing settings and changes nothing else.

**Check.** Mention `@Claude` in the affected channel. A normal reply in place of the permission message shows that the fix worked.